**How to prioritize AI defense, following Uber CISO Philip Martin**

In an interview that Anthropic published on October 13, 2026, Philip Martin, Uber's Chief Information Security Officer (CISO), named two priorities for defenders securing AI systems. Both involve the harness, the environment where a person enters a prompt and an agent calls tools.

**Priority one: detect and intervene in real time**

1. Get as close as possible to the human entering a prompt in a harness.
2. Warn that person about the request itself. Martin's sample wording was "You probably don't want to do that."
3. Warn them about the model's next step. His second example was "The tool this model is about to call, the place it's about to connect to, is probably not something you want to happen."

Uber has a product built for work at this level. AI Detection and Response (ADR), which Uber open-sourced, is designed to gather real-time telemetry and take real-time action in the agent harnesses that Uber deploys.

**Priority two: understand emerging patterns**

Martin described a cycle that Uber runs:

1. Look at the data for trends in model behavior, in many cases with the assistance of LLMs.
2. Discover new behaviors as they appear, including ones the team did not know were possible.
3. Build safeguards against those behaviors back into the real-time platform.
4. Find the further behaviors that emerge. Martin said they emerge "because constraints create new behaviors."

The two priorities are linked at step 3, where findings from pattern analysis become safeguards in the real-time platform.